**Q: If a `Stop` hook in Claude Code adds context, isn't it too late? The turn is already over. And what about a hook that runs after a model switch?**

It isn't too late. When a `Stop` or `SubagentStop` hook returns `additionalContext` inside `hookSpecificOutput`, Claude Code places the string at the end of the turn as non-error feedback, and the conversation continues so Claude can act on it:

```json
{
  "hookSpecificOutput": {
    "hookEventName": "Stop",
    "additionalContext": "The most recent CI run failed."
  }
}
```

`PostModelSwitch`, which runs after the session's model changes, has different timing. Its `additionalContext` arrives with the next request after the switch.